A 500 response with `missing_host_user_id` from the partner-built Zoom plugin's chaining example means `ZOOM_HOST_USER_ID` is not set; server-to-server (S2S) meeting creation needs that explicit host. Once it is present, the example sends a Bearer-authenticated JSON POST to `https://api.zoom.us/v2/users/{hostUserId}/meetings`. The body holds `topic`, `start_time`, `type: 2`, a `duration` that falls back to 30 and a `timezone` that falls back to `UTC`. All of this happens in the Express route `/api/meetings`.

```js
const hostUserId = process.env.ZOOM_HOST_USER_ID;
if (!hostUserId) {
  return res.status(500).json({ error: 'missing_host_user_id', detail: 'Set ZOOM_HOST_USER_ID for S2S meeting creation' });
}
```